**Troubleshooting entry: Claude Desktop on 3P opens to the claude.ai sign-in screen**

**Symptom:** A device has a profile or a local configuration for Claude Desktop on third-party (3P), yet the app shows the standard claude.ai sign-in screen where the home screen should be.

**Meaning:** The configuration was not read. A configuration error is a different symptom, and it indicates that the app read the configuration and can't use it.

**Causes on any platform**

- *Timing.* The configuration was applied while the app was running. Fully quit the app and relaunch it.
- *The `inferenceProvider` key.* The key is missing, or its name is misspelled. An unrecognized value also produces this screen when it sits in the local configuration file.
- *Mismatched locations.* The configuration went into the local config file while you are checking the managed location, or the reverse.

**Cause on macOS**

The device carries both a user profile and a machine profile for the app. Copy the keys that you still need into the machine profile, and then remove the user profile.

**Causes on Windows**

- Policy under `HKCU` gives `inferenceProvider` a value that the app doesn't recognize.
- The configuration is in `HKCU\SOFTWARE\Policies\Claude`, and machine policy also exists under `HKLM\SOFTWARE\Policies\Claude`. The app ignores the `HKCU` configuration in that case. A value of type `REG_EXPAND_SZ` under the `HKLM` key counts as machine policy although the app can't read it. The telltale sign is that `reg query` displays the value while the app reports the managed configuration as invalid or absent.

Deployments that use the Enterprise Admin Console have their own setup troubleshooting guidance.